**I'm pulling speaker bios out of conference pages with structured outputs. What do I change in the request itself for Claude Sonnet 5.6?**

Two things, and both apply to strict tools as well. First, let the schema accept `null` for any value that the input text may lack. If `affiliation` is required and a page omits it, Claude Sonnet 5.6 can make one up or fail to match the schema. A prompt instruction to return `null` isn't enough, so define the property like this:

```json
{"anyOf": [{"type": "string"}, {"type": "null"}]}
```

Second, set `max_tokens` to about twice the output that you expect, with thinking counted in, because a response can use more output tokens than it returns. The Java and PHP SDKs call the parameter `maxTokens`, and C# and Go call it `MaxTokens`.